The Jotform Sign plugin for Claude turns simple natural language prompts into agreements, forms, and other signable documents. After a document is generated, the user continues in conversation with Claude to customize its fields, its recipients, the signing order, and its workflows. Generation from a prompt comes first, and the conversational customization follows.